**`setup.force=true` and Helm setup reruns**

`--set setup.force=true` runs setup on a Helm install of a Claude Enterprise MCP tunnel that uses your own certificate authority (CA). Add it after `-f values.yaml` when applying the change, with the release left installed:

```bash
-f values.yaml --set setup.force=true
```

This belongs to cases other than a failed first install or a failed upgrade. After a failed upgrade, leave the release installed and run the same `helm upgrade` again.